A real-estate listing service sends 25 MB requests full of property material to Claude. They worked in the prototype on the first-party Claude API, but the team is now moving to a cloud provider and wants to know where the same payloads will still fit.

Cloud platforms accept smaller requests than the 128 MB the first-party API allows for Messages. Amazon Bedrock caps requests at 20 MB. Claude Models on Google Cloud (Google managed) caps them at 30 MB. The three Anthropic-operated platforms, Claude Platform on AWS, Claude Models on Google Cloud (Anthropic managed), and Microsoft Foundry, take Messages and Token Counting requests of up to 32 MB.

A 25 MB request is therefore too large for Bedrock and fits on the other four. On Bedrock the team must trim requests to 20 MB. Each platform's documentation has its current values.